**Q: Still pinned to Claude Mythos 5, not 5.1. Which cloud platforms let me append a system message later in the conversation?**

Claude Mythos 5 supports mid-conversation system messages through the Messages API on Claude Models on Google Cloud (Google managed) and Microsoft Foundry (hosted on Anthropic). You use them by adding a `role: "system"` entry to `messages` where the instruction starts to apply. The model is absent from three lists: Amazon Bedrock (bedrock-runtime), Claude Platform on AWS and Microsoft Foundry (hosted on Azure). Watch the Bedrock naming, because Amazon Bedrock is listed separately from bedrock-runtime and that list does include Claude Mythos 5. If bedrock-runtime is your target, Claude Mythos 5.1 and Claude Mythos 5.2 are supported there, through InvokeModel only.